**Severity scale for MCP server log messages**

From the most severe down, the scale runs `emergency`, `alert`, `critical`, `error`, `warning`, `notice`, `info` and finally `debug`, eight steps in all. The Model Context Protocol (MCP) did not design this scale itself; it follows the standard syslog severities defined in RFC 5424. These eight values are the log levels of the MCP Logging feature for server-to-client log messages, which protocol version `2026-07-28` marks as deprecated.